`"recordCount"` is added to each query's properties by the Common Room `watchlist` skill to get the total number of matches. The skill fetches at most the top 50 rows, sorted by the lead score the seller uses for accounts, because Organization can't sort by date. Without a score, it says the rows aren't ranked. When more rows match than were fetched, it states how many were left out and offers to narrow the watchlist to one segment or to only the accounts the seller owns.